**Keeping a call open while subtitles are timed**

Timing the subtitles for a lecture takes seven minutes on an e-learning platform. The developer answers Claude's `align_subtitles` call with the text "Queued, more to come" and plans to send the finished file name later.

The Claude API doesn't take that sentence as a signal. A first result without `status` is final whatever its `content` says, so the call accepts no late results, which are further results for the same `tool_use_id`. The field that keeps a custom tool's call open is `status`:

```json
{
  "type": "tool_result",
  "tool_use_id": "toolu_01",
  "content": "Started job 31. The alignment is still running.",
  "status": "running"
}
```

With `running`, the call is still in progress and accepts more results. This is part of async tools, which need a supporting model and the wait tool's entry, `{"type": "wait_20261101", "name": "wait"}`, in `tools`.